Cache breakpoints are the points in a Claude API request that are marked with `cache_control` for prompt caching, and a single request can contain several of them. Their order matters. Tools come first, if the request provides any. The system prompt comes second, if one is provided. Messages come third, after both of those components.